A new hire on a school timetable tool has learned that calls to Claude come back as neat C# objects such as `Message`. Asked to retrieve a file from the Claude API by its ID, she looks for a matching class that holds the parsed result and finds none.

File download is one of the Anthropic C# SDK's binary-response methods. These exist for API responses that shouldn't necessarily be parsed, such as non-JSON data, and they return `HttpResponse`.

```csharp
using System;
using Anthropic.Models.Files;

FileDownloadParams parameters = new() { FileID = "file_id" };

var response = await client.Files.Download(parameters);

Console.WriteLine(response);
```

The request side is familiar: a `FileDownloadParams` from the `Anthropic.Models.Files` namespace, with `FileID` set, goes into `client.Files.Download`. Only the return value differs, since the SDK hands over the response without turning it into a model class.